**curl command to archive an MCP tunnel with the Claude API**

*Can someone give me a curl one-off for archiving a tunnel? Not sure what JSON goes in the body.*

No JSON is needed. The Archive Tunnel call is an empty POST, with the tunnel ID in the URL:

```bash
curl https://api.anthropic.com/v1/tunnels/$TUNNEL_ID/archive \
    -X POST \
    -H 'Content-Length: 0' \
    -H 'anthropic-version: 2026-10-21' \
    -H 'anthropic-beta: mcp-tunnels-2026-06-22' \
    -H "Authorization: Bearer $ANTHROPIC_API_KEY"
```

Set `TUNNEL_ID` to the MCP tunnel's `tnl_...` ID and `ANTHROPIC_API_KEY` to your API key. `Content-Length: 0` marks the body as empty. The `anthropic-beta` value is required by the Claude Tunnels API, which is in research preview and may change without a deprecation period. Double-check the ID before you run the command, since archiving a tunnel is irreversible.